**`sshHostCommands` and shell syntax**

The `command` field of a Claude Desktop `sshHostCommands` entry, which runs your tool to create a remote machine, holds a program and its arguments. Shell syntax such as pipes, variables, or quoted arguments belongs in a separate file. On macOS and Linux, write an executable script that starts with a shebang (`#!`) line and set `command` to the script's absolute path. On Windows, put the syntax in a `.cmd` or `.bat` file, which Desktop runs through `cmd.exe`.

```json
"command": "/opt/acme/create-devbox.sh"
```

The script path shown is a placeholder.